**Worked example: creating a telemetry destination and reading the response**

An engineer runs an OpenTelemetry collector at `https://gateway.example.com` and wants it to receive spans from every workspace in a Claude API organization. The beta create endpoint needs a base URL and a `workspaces` object:

```bash
curl https://api.anthropic.com/v1/organizations/telemetry_destinations \
    -H 'Content-Type: application/json' \
    -H 'anthropic-version: 2026-10-21' \
    -H "Authorization: Bearer $ANTHROPIC_API_KEY" \
    -d '{
          "endpoint_url": "https://gateway.example.com",
          "workspaces": {
            "type": "all"
          }
        }'
```

The 200 response is a `BetaTelemetryDestination` object. The engineer reads three parts of it.

**1. `traces`.** This field holds the trace settings `content_mode`, `enabled`, `endpoint_url` and `max_content_bytes`. The request left `traces` out, so every setting takes its default: `content_mode`, which describes what the exported spans contain, is `metadata_only`, and `enabled` is true.

The destination has no traces URL of its own, so `traces.endpoint_url` is `null`. The API then posts to the top-level `endpoint_url` plus `/v1/traces`, here `https://gateway.example.com/v1/traces`. Had the engineer registered a full traces URL for a collector with a different path, the field would show that URL exactly as registered, and the API would post to it.

**2. `delivery_health`.** The `traces` object under it reports the latest results of span deliveries in this shape, shown with placeholder values:

```json
"delivery_health": {
  "traces": {
    "last_error": "last_error",
    "last_error_at": "2019-12-27T18:11:19.117Z",
    "last_success_at": "2019-12-27T18:11:19.117Z"
  }
}
```

**3. `updated_at`.** This date-time marks the last change to the destination's configuration or state. It answers a different question from `delivery_health`: as delivery results come in and those fields change, `updated_at` stays where it was.